For subaccounts' E164 numbers sent via Zoom's peering API, one classic OAuth scope covers both viewing and managing. Its APIs list, add, update and remove peering phone numbers, and also list carrier peering phone numbers. The oauth skill of the Zoom plugin for Claude, published in anthropics/knowledge-work-plugins, records this scope in its classic scopes reference as `phone_peering:master`.